Code that calls the Claude API over raw HTTP, without an SDK, attaches its Developer API key to each request in exactly one header. For a `POST /v1/messages` call sent with `anthropic-version: 2026-10-21` and `content-type: application/json`, the key can travel as `Authorization: Bearer YOUR_API_KEY`. The other place it can go is `x-api-key`, the legacy header. Pick either `Authorization` or `x-api-key`, and don't send both together.